Architects at Jonas's firm pass drawings to each other during video reviews. He maintains their Windows meeting tool and wants it to notice when a document starts going out, when one comes in, and how far along a transfer is.

Zoom Meeting SDK chat reports file transfer through three callbacks of `IMeetingChatCtrlEvent`, the chat event listener interface: `onFileSendStart(ISDKFileSender* sender)`, `onFileReceived(ISDKFileReceiver* receiver)` and `onFileTransferProgress(SDKFileTransferInfo* info)`. Each passes a different object type. The Windows chat example in the Zoom plugin for Claude (anthropics/knowledge-work-plugins) overrides all three in its `MeetingChatEventListener` class. It prints a line for the first two and leaves the progress handler for the developer to fill in:

```cpp
void MeetingChatEventListener::onFileSendStart(ISDKFileSender* sender) {
    std::cout << "File send started" << std::endl;
}

void MeetingChatEventListener::onFileReceived(ISDKFileReceiver* receiver) {
    std::cout << "File received" << std::endl;
}

void MeetingChatEventListener::onFileTransferProgress(SDKFileTransferInfo* info) {
    // Handle file transfer progress
}
```